**Why a staggered Claude Desktop device stopped updating**

A device on the slower `staggered` channel that gets no updates may be running a version newer than the channel's current release; updates resume only once the channel moves past it. Devices can end up ahead after time on `stable`, the default. That occurs through a deliberate switch, through deleting the setting, or through putting it only where the device doesn't look. Each case brings a newer release, and returning to `staggered` doesn't downgrade the app. The Claude Desktop key involved is `releaseChannel`.